Migrating Claude apps gateway policies gradually, one block now and the rest later, doesn't work when renaming the Claude Code settings key. The gateway won't boot on a configuration like this:

```yaml
managed:
  policies:
    - match: { groups: [no-web] }
      code:
        permissions: { deny: ["WebFetch"] }
    - match: {}
      cli:
        availableModels: [sonnet]
```

Rename all the blocks together in one change. The failure comes from the mixed-keys rule: a file may not contain `code` alongside `cli` or alongside the older `settings` spelling.